**Q: One of my sessions runs with permissions bypassed. Can another session just message it? And can I tell when a notification came from another session?**

Such a message waits for you. Version 0.3.224 of the Claude Agent SDK for TypeScript added the `crossSessionInbound` and `dialogExpiry` settings. With that release, cross-session messages sent to a session running with bypassed permissions are held for your approval, while messages to other sessions auto-deliver.

For your second question, 0.3.224 also added `subkind: 'peer-send-message'` to the `task-notification` member of `SDKMessageOrigin`. It marks a notification raised by a cross-session `SendMessage`. Later releases refined delivery: 0.3.234 let a host-injected peer `origin` declare the sender's permission class in `fromMode`, so a same-class message is delivered to a recipient that runs without asking.